After a week of slimming down a language-tutoring agent, a developer sees smaller requests but a higher bill. She had switched on several token-saving changes at once, including clearing old tool results, and had tracked only token counts.

Token-trimming levers on Claude Platform interact with the prompt cache and with each other. The cache is a byte-exact prefix match over the request, so a change invalidates everything after it, and the affected part is written again instead of read. A write to the 5-minute cache costs 1.25x the input price, while a read costs a small fraction that differs by model. Not every lever saved money when Anthropic measured it: on a model earlier than Claude Opus 5.5, context editing made a short triage run cost more.

She should judge each lever by its net effect on cost, and after each change use cache diagnostics to confirm that the cached prefix survives.